A dispatch assistant for a courier company treats every failure around conversation summaries alike: wait and resend. Its developer wants to separate failures worth retrying from those that need a fix.

On-demand compaction on the Claude API (beta header `compact-2026-09-04`) returns a `compaction` block holding a summary, which later requests carry. Either kind of request can fail outright.

A 529 `overloaded_error` whose `error.details.error_code` is `compaction_unavailable` signals a transient server problem, either while producing a block or while reading one that was sent back. That one she retries.

For 400 errors, she reads the message, which in most cases says what to remove or resend. Some also include an `error.details.error_code` beginning with `compaction_`, such as `compaction_block_misplaced`. Parameter errors, for example a field that cannot be combined with `compaction`, have only the message, so her handler must cope with the code being absent.